Finding the cheapest setting at which one Claude model still does your work well comes before any decision to bring in a second model, since a multimodel design must outperform what the single model already achieves. The test uses your real traffic at two or three levels of effort, the parameter controlling how much the model thinks, calls tools and checks itself. Do not switch top-level effort partway through a session, as that invalidates the prompt cache and skews the numbers. This one-session-per-level test is called an effort sweep.